**Briefing: what the two sample pulse day records show**

The pulse day record contract in Anthropic's claude-for-manufacturing plugin defines the daily per-site row that the `morning-plant-pulse` skill writes for the Operations Command Center dashboard. It includes a YAML example with sample data for two consecutive production days at a site called Fairview. The first day is complete. On the second, the downtime export did not land.

| Field | 2026-08-30 | 2026-08-31 |
|---|---|---|
| `data_complete` | `true` | `false` |
| `oee` | 0.712 | null |
| `availability` | 0.874 | null |
| `performance` | 0.833 | null |
| `downtime_minutes_total` | 95 | null |
| `loss_usd.downtime` | 1187.50 | null |

On 31 August, `downtime_by_reason` and `uncoded_share` are null as well, and `gaps` names the missing export. None of these values is written as 0.

**Averages.** Because the second record has `data_complete: false`, a reader excludes it from week-over-week averages and reports how many days each average rests on. Its null metrics are gaps, and its remaining metrics are plotted as partial.

**Exceptions.** The `exceptions` list is required, so both records have it. The first day lists one entry, with `ref` WO-88412, `kind` `late_job` and the `commitment_impact` "Example Hydraulics PO ships 2 days late". The second day has `exceptions: []`. Those three keys make up every entry. A class 6 record is never listed unless it carries `contradicted_by` in the dataset, and an entry admitted that way has the `kind` value `one_sided_contradicted`.